**Q: The merchant agent in commerce-agents has one percentage limit that covers any price change, sale or not, correct?**

No, there are two caps, and each bounds a different kind of change. In the merchant agent's pricing-promotions skill, part of Anthropic's anthropics/commerce-agents repository, `max_price_delta_pct` bounds a permanent price move, and `max_promotion_discount_pct` bounds a promotion's depth, meaning how deep the discount goes. Both caps come back from `get_pricing_context`, the tool the skill has Claude read first for each listing. The skill also sets an order for the reply: Claude is told to state the caps before giving a figure, so the operator reads the limits ahead of the proposed number.